`webinar:master`, the Zoom classic OAuth scope for viewing and managing a sub account's user webinars, extends to polls, surveys, live streaming and branding. The Zoom plugin's classic scopes reference (anthropics/knowledge-work-plugins) lists APIs to create, get, list, update and delete polls, and to get, update and delete surveys. Its streaming APIs are Get live stream details, Update a live stream and Update live stream status. Branding APIs cover session branding, name tags, wallpaper and virtual backgrounds, including Set webinar's default branding virtual background.